**Q: Never used Claude Tag. What's the very first thing to do?**

Add @Claude to a channel and see what it can read there. That is the starting point for Claude Tag.

From there you can build toward a specific job. For meeting notes from calls, for instance, you connect your tracker to the project channel where the call recorder posts transcripts and give Claude the job as a standing responsibility, an instruction sent once that applies to each later transcript. For more background, there is a course called Introduction to Claude Tag, and the Claude Tag docs cover making documents, tickets and hosted pages from a thread.